**Q: My Agent Skill makes runs slower and uses more tokens than no skill at all. Does that mean it failed?**

Not by itself. Look at the `delta` object in `benchmark.json`, the file that summarizes an eval iteration. It holds the differences between the with-skill and without-skill configurations:

```json
"delta": {
  "pass_rate": 0.50,
  "time_seconds": 13.0,
  "tokens": 1700
}
```

The `delta` shows what the skill costs (more time, more tokens) and what it buys (a higher pass rate), and you weigh one against the other. A skill that adds 13 seconds but improves pass rate by 50 percentage points is probably worth it. One that doubles token usage for a 2-point improvement might not be.